**Status of `budget_tokens` at a glance**

`budget_tokens`, the thinking-budget parameter of the Claude Messages API, has two different statuses on recent models.

| Models | Status | Effect of sending it |
| --- | --- | --- |
| Claude Fable and Mythos 5/5.1/5.2 | Removed | 400 error |
| Claude Opus 4.7 and later | Removed | 400 error |
| Claude Sonnet 5 and later | Removed | 400 error |
| Claude Opus 4.6, Claude Sonnet 4.6 | Deprecated | Use adaptive thinking instead |

For every model in the table, the replacement is adaptive thinking, requested with `"thinking": {"type": "adaptive"}`.